**Scenario: replacing an attached file while a Claude Managed Agents session is open (Ruby SDK)**

A developer has attached a spreadsheet export to a running session and then notices that it was the wrong export. A new session is not required to change attachments, because the Ruby SDK can add and remove resources on an existing one. A resource is an item attached to a session, such as a file or a memory store.

She uploads the corrected export first. `client.beta.files.upload` receives a `Pathname`, and the ID on the returned object is what a session refers to.

```ruby
require "pathname"
corrected = client.beta.files.upload(file: Pathname("data.csv"))
```

Next she looks at what is attached. Entries arrive in `.data`. A memory store entry has no `id`, so her loop leaves it out by testing the type, which is a Symbol.

```ruby
listed = client.beta.sessions.resources.list(session.id)
listed.data.each { |entry| puts "#{entry.id} #{entry.type}" unless entry.type == :memory_store }
```

The wrong export was attached earlier, and she kept the result as `old_resource`. Detaching takes its resource ID first and names the session by keyword.

```ruby
client.beta.sessions.resources.delete(old_resource.id, session_id: session.id)
```

Last, she attaches the corrected file to the same session.

```ruby
resource = client.beta.sessions.resources.add(session.id, type: "file", file_id: corrected.id)
puts resource.id # "sesrsc_01ABC..."
```

Two IDs now describe the new attachment. `corrected.id` identifies the upload, and the `sesrsc_` value identifies the resource on the session. She stores the second one in case she needs to detach it later.